A recruiting chatbot on Claude Fable 5.1 shortens old messages to save tokens before resending the conversation with its thinking blocks, the model's reasoning from earlier turns. On a freshly opened account, the trimmed requests return a 400 error.

From September 1, 2026, the API checked on Claude Fable 5.1 that nothing before a replayed thinking block had changed. If `system`, `tools`, or an earlier message differs, replaying the block returns a 400 error for accounts that are new on or after August 31, 2026. Shortening an old message is such a change. On Claude Models on Google Cloud (Google managed) and Amazon Bedrock, whether an account counts as new goes by its first use of any Claude model there.

The chatbot avoids the error by resending `system`, `tools`, and earlier messages exactly as they were whenever a thinking block follows them.